A staff engineer notices that her team now writes code faster with AI, yet changes pile up waiting to be checked. Anthropic's case study on Medgate describes this effect: when AI accelerates code generation, the development bottleneck shifts to review and testing. The consultancy OWT set a rule for the telemedicine provider's pilot projects, requiring all pull requests (PRs) to undergo AI-enhanced review before merging. Claude Code analyzed every PR for four healthcare-specific concerns: data privacy compliance, medical device regulations, security vulnerabilities and code quality. The case study says the system caught potential issues before they reached production, ranging from data protection violations to performance problems that could affect system reliability. It credits these reviews with a 50% improvement in code quality during the pilot.